The `diligence-grid` agent from anthropics/claude-for-legal relies on the deploying team's configuration in three places. Watch mode classifies uploads against the request-list categories in the corporate-legal `CLAUDE.md`, so `/corporate-legal:cold-start-interview` should be re-run before watch mode is wired into a live deal. `grid-writer` prepends the work-product header from `## Outputs`, which differs for lawyer and non-lawyer reviewers and should be confirmed with the legal team. The agent never posts to Slack directly: a `handoff_request` tells the orchestrator which channel to use, and the deal channel is set in the `CLAUDE.md` House style section.